**Cloud Cowork session, Claude Enterprise, own key. Searching for a phrase from inside the session finds nothing. Why?**

Search can't see inside that session. In a Claude Enterprise organization with a customer-managed encryption key (CMEK), Cowork sessions in the cloud aren't indexed, so search matches only their titles. A phrase that appears in the body of the session but not in its title won't bring it up.

Cloud runs of scheduled tasks count as Cowork sessions in the cloud, so the same limit covers them: you can find a run by words in its title, but not by its content. Chats and project files behave differently, since those added or updated after your key takes effect are indexed under your key.